**Q: If an employee isn't allowed to use a particular MCP server, does their client still get a token and then get blocked later?**

No, the check happens earlier than that. In the Enterprise-Managed Authorization extension for the Model Context Protocol (MCP), the enterprise identity provider (IdP) evaluates access policies before it issues any tokens. Those policies include group membership, role assignments and conditional access rules.

An employee who lacks authorization receives an appropriate error, and the MCP client never receives a token for an unauthorized server. For example, if policy limits an MCP server to one group and an employee outside that group tries to use it, the IdP denies the request at policy evaluation, so the client gets no token for that server.